Sanjay's team writes a review after every outage, and almost nobody reads them again. Before arguing that an incident assistant should have access to that history, he wants to see what an agent loses without it.

He can test this in the SRE / Incident Response Agent breakout of Anthropic's agent-sdk-workshop repository. Its mock data includes past post-mortems, the write-ups of earlier incidents, so that the agent can check whether a problem has happened before. Removing the `knowledge` component leaves the agent unable to check those post-mortems. The question to watch is whether the agent then misses the pattern from the mock Feb 14 incident.

Sanjay runs the checkout investigation with `knowledge` included, asks "Has something like this happened before?", then removes the component and repeats the question to see whether Feb 14 still comes up.